When a Claude Code plugin needs push notifications from its Model Context Protocol (MCP) server, a persistent connection, real-time data streaming or low latency, the plugin-dev mcp-integration skill points to a type that communicates in both directions in real time. Its sample entry has a `wss://` address as the `url` and a bearer token in `headers`:

```json
{
  "realtime-service": {
    "type": "ws",
    "url": "wss://mcp.example.com/ws",
    "headers": {
      "Authorization": "Bearer ${TOKEN}"
    }
  }
}
```

The value `"ws"` in the `type` field selects this kind of server, which is called WebSocket.